"Preparing your security program for AI-accelerated offense" contains many recommendations that, by Anthropic's own account, are already part of the existing security consensus. Anthropic said it prioritized them according to which controls it has seen hold and which it has seen degrade. For an organization that reports against SOC 2 and ISO 27001, Anthropic said the recommendations map directly onto controls the organization is already tracking.